Filtering remote sessions (those that run in the cloud) by project and by user in a single Claude Compliance API request is not possible. A project-filtered request also fails when it names no organization or more than one. In each case `GET /v1/compliance/apps/sessions/remote` responds with status 400 and type `invalid_request_error`. To get a valid request, drop `user_ids[]` and send a single `organization_ids[]` value alongside `project_ids[]`.